To scaffold a commerce agent on Anthropic's reference packages, Claude needs a copy of those packages to read first. It gets one in one of three ways: the repo it is already in, if `shopping-agent/core/shopping_agent/backend.py` is present there; an existing local clone; or a fresh clone of `https://github.com/anthropics/commerce-agents.git` placed under `/tmp`. Claude records which tag or commit it is using and reads the reference files before producing code. These instructions make up the first step of the commerce-builder plugin's `/scaffold-commerce-agent` command.